Being almost right is not good enough in the environments where professional AI has to work, Anthropic argued in its July 8, 2026 piece on Thomson Reuters. Work that must ultimately stand up in court was the case in view, and Thomson Reuters CTO Joel Hron regarded three directions as the next frontier to push on for it: longer-horizon work, improved context management and tool calling an agent can depend on. According to the piece, models like Claude Fable 5 are being built around those directions.